To ship a licensed font, original or modified, together with any software, whether bundled, redistributed or sold, every copy has to carry the copyright notice and the license. Three placements are accepted: a stand-alone text file, a human-readable header, or the appropriate machine-readable metadata fields in text or binary files, provided users can view those fields easily. This is Condition 2 of the SIL Open Font License Version 1.1, included in the third-party notices of Anthropic's anthropics/skills repository.